**Pull request description: route identity resources through an `admin` provider alias**

**Problem.** Our configuration for the Anthropic Terraform provider (beta, Claude API) holds agents together with a service account and a federation rule. Running `terraform plan` under an ordinary workspace login ends in an error at the service account. A login or federation profile lacking `org:admin` has no view of service account or federation resources, so plan, apply and destroy all halt there and leave them in state.

**Rejected fix.** Someone proposed `terraform state rm`. The error is no evidence of deletion, so the entries stay. After this change we plan again with `org:admin`, and anything truly missing will appear as a resource to create.

**Change.** The workspace already exists, which lets one configuration manage both kinds of resource through two provider blocks.

```hcl
provider "anthropic" {
  organization_id = var.organization_id
}

provider "anthropic" {
  alias           = "admin"
  organization_id = var.organization_id
  profile         = "admin"
}

resource "anthropic_service_account" "deployer" {
  provider = anthropic.admin
  # remaining arguments unchanged
}
```

Every organization resource now carries `provider = anthropic.admin`, and the organization data sources got the same line.

**Before you test locally.** `admin` must be an organization-level `ant` profile. The unaliased block takes the active profile at a terminal, so confirm that the active one is your workspace login.

**Follow-up for CI.** Pipelines use Workload Identity Federation, with scopes matched to resources. The agents need a federation profile with `workspace:developer`. The organization resources need a federation rule with `org:admin`, aimed at a service account whose `organization_role` is `admin`. Only the Claude Console can create that rule, so it is outside this pull request.